A museum's digital team is planning an MCP server so that Claude can work with their collection. They hold catalogue notes, photographs, audio guides and long documents, and the project lead asks whether a tool is limited to sending back plain strings.

It is not, according to the tool-design reference of the `build-mcp-server` skill in Anthropic's `mcp-server-dev` plugin (repository anthropics/claude-plugins-official). That reference says tools can return more than strings and lists five content types. The default is `text`, shaped `{ type: "text", text: string }`. Beyond it are `image`, for screenshots, charts and diagrams; `audio`, for TTS output and recordings; `resource_link`, a pointer that the client fetches later; and embedded `resource`, which places the full content inline. Catalogue notes fit the default `text` type, while the other four cover pictures, sound and files.